**My assumption is that every new Cowork session starts with a blank browser, so I'd have to sign in to the same sites again each time. Correct?**

That assumption is mistaken. Sign-ins made in Cowork's built-in browser, the one that opens in the side panel when a task needs a website, are shared across Cowork sessions. Anthropic's changelog puts it this way: "Your sign-ins are shared across Cowork sessions, so you log in once." If you sign in to a dashboard during one Cowork session, that sign-in carries over to a later session in which Claude needs to pull numbers from the same dashboard.